**Won't people take my work less seriously if I admit AI was involved? I'm tempted to keep it vague or say nothing.**

In most cases the effect runs the other way. A specific AI diligence statement, one that describes what AI did, what you did and how you checked the result, tends to make work more credible. It shows that you were thoughtful about your process, that you verified the output, and that you are confident enough in the result to say exactly how it was made.

Vague or absent disclosure is what erodes trust. The damage is greater when someone discovers the AI involvement later.